The Scapegoat plugin for Claude includes a guard that holds back certain actions until the user gives explicit approval. Its marketplace listing names four kinds of action that the guard blocks: commits, pushes, `terraform apply` and remote writes. Each of these stays blocked until the user types yes.